**Questions and answers about Menti by Mentimeter**

*What is it, and where is it found?*
Menti is a plugin for making Mentimeter presentations. It can be added to Claude from its page in the Claude marketplace, claude.com/marketplace/plugins/menti.

*Does it cost anything?*
Mentimeter's listing says: "Create interactive presentations for free with Menti."

*Must the audience be in the same room?*
No. Mentimeter says the presentations engage audiences both online and in person.

*How do people take part?*
Each participant can join on a laptop or a phone. From there, by Mentimeter's account, they answer questions, share ideas and contribute in the moment. The formats on offer are word clouds, Q&As, live quizzes and real-time polls.

*Are the slides fixed once Menti has produced them?*
They are not. A user can edit them and change their order as much as they like.

*Who sees the audience's answers?*
That is the user's decision. One option makes responses visible to everyone, and the other keeps them private, which Mentimeter presents as a way to reduce bias.

*Which tools come with the plugin?*
The marketplace listing names eight:

- `create_presentation`
- `get_presentation`
- `get_presentation_results`
- `list_presentations`
- `list_themes`
- `modify_presentation`
- `modify_presentation_settings`
- `show_presentation_preview`